**Keeping the main Claude Code session from filling up**

Too much content in the context window can add noise that makes Claude less effective. In Claude Code, work that can be done without the full conversation history can be moved out of the main session and into a separate, isolated context, which prevents bloat in the main one. The feature that provides this isolation is the subagent.